"Output schemas must represent object types due to MCP spec limitations." That `ValueError` message came from FastMCP, a Python SDK counted among the most popular for the Model Context Protocol (MCP). To cope with object-only output, the SDK put non-object return values inside a dataclass named `_WrappedResult` and used its own extension, `x-fastmcp-wrap-result`, so clients could unwrap them, which demanded corresponding logic on the SDK side and the client side. SEP-2106, a Final proposal created 2026-01-06, described these workarounds as evidence of real friction.